For weekly changelogs, a technical writer named Saoirse has Claude Code read the history of the main branch. She pre-approved it with `Bash(git log * main)`, yet in Manual mode she wants to know exactly which commands the rule covers before trusting it.

In a Claude Code Bash permission rule, a `*` in the middle stands in for whatever text sits between the fixed words. `Bash(git log * main)` therefore matches these commands:

```
git log --oneline main
git log -5 main
git log --output=<file> main
```

The third line shows that any option in that position qualifies, `--output` included. Two nearby commands fall outside the rule. `git log main`, with no option between `log` and `main`, isn't matched, and neither is `git push origin main`, because the words before the `*` must be `git log` as written.